**Delete User Profile on Claude Platform on AWS**

On Claude Platform on AWS, Delete User Profile is called at a regional `aws-external-anthropic` host with a SigV4-signed request:

```bash
curl https://aws-external-anthropic.$AWS_REGION.api.aws/v1/user_profiles/$USER_PROFILE_ID \
    -X DELETE \
    -H 'anthropic-version: 2026-10-21' \
    --aws-sigv4 "aws:amz:$AWS_REGION:aws-external-anthropic" \
    --user "$AWS_ACCESS_KEY_ID:$AWS_SECRET_ACCESS_KEY" \
    -H "x-amz-security-token: $AWS_SESSION_TOKEN" \
    -H "anthropic-workspace-id: $ANTHROPIC_AWS_WORKSPACE_ID"
```

The `--aws-sigv4` option signs the request with the AWS key pair given in `--user`. Two further headers carry the session token and the workspace ID. Stop sending the profile's `uprof_` ID before deleting it.